Marcus oversees operations at a marketing agency on Claude Enterprise. He has noticed that people open a new conversation to tidy an email or summarize meeting notes and never touch the model picker. He wants these everyday tasks to begin on a model he chooses.

Enterprise admins can set a default model, meaning the model that new conversations start with. The setting applies across chat, Cowork, and Claude Code. The Claude changelog entry of July 1, 2026 gives the reason for it: "so routine work doesn't default to the most expensive option." The default was announced alongside model entitlements, a beta feature that controls which models and effort levels users can access. The two do different jobs for Marcus. Entitlements decide what is available, and the default decides where a new conversation begins.